A solo family lawyer does much of her drafting with Claude, but whenever she needs a client's contact record, an open task or the hours billed on a matter, she switches to her practice software, finds it, and switches back. She wants those records reachable from the window where she already works.

Her firm runs on MyCase, the legal practice management software made by 8am, and the Claude marketplace lists a plugin called 8am MyCase that connects it to Claude. Its listing says users can "look up and update matters, contacts, tasks, time, and billing without leaving your AI workspace." She selects Add to Claude on the listing and signs in with her own MyCase account. Looking things up is then a plain-language request. Having Claude add or update records for her requires the Advanced MyCase plan.